Why would a batch's prompts and responses sit outside the company's own bucket, even though the Claude Platform workspace has that bucket attached? This is how batches behave under Enterprise Frontier Safeguards (EFS) when the organization doesn't have Legacy Zero Data Retention (ZDR): Anthropic keeps that batch content elsewhere. A refusal of a new batch points to the other case, where EFS is on for the workspace and the organization does have Legacy ZDR.